**Q: I've initialized the Zoom Video SDK on Linux. How does my C++ bot actually get into a session?**

Fill in a `ZoomVideoSDKSessionContext` and pass it to `joinSession`. The video-sdk/linux skill in the partner-built Zoom plugin (in the anthropics/knowledge-work-plugins repository) identifies the session and the bot with four fields: `sessionName`, `sessionPassword`, `userName` and `token`, where the token is a JWT.

```cpp
ZoomVideoSDKSessionContext session_context;
session_context.sessionName = "session-name";
session_context.sessionPassword = "password";
session_context.userName = "Linux Bot";
session_context.token = "jwt-token";

IZoomVideoSDKSession* session = video_sdk_obj->joinSession(session_context);
```

Here `video_sdk_obj` is the `IZoomVideoSDK*` created earlier with `CreateZoomVideoSDKObj()` and initialized. The `joinSession` call returns an `IZoomVideoSDKSession*`, a pointer to the session object.